A savings ceiling is the most a Claude API cost lever could save on a given workload, used as a planning number for ranking levers. Computing one depends on pricing multipliers such as the prompt cache write rates and the batch discount. Any quoted multiplier is only current as of when it was written, so the values should be confirmed on the Pricing page before the ceiling is calculated. The cache-read rate needs the same lookup, and it differs by model.